**`left_mouse_up` in the Claude Messages API browser toolset**

`left_mouse_up` is a tool in the browser toolset of the Claude Messages API, and its input type is `BrowserLeftMouseUpInput`. It releases the left mouse button at a viewport coordinate, that is, at a pixel position in the browser viewport. The companion tool `left_mouse_down` presses and holds the left button, and the two are paired to perform a custom drag.